**I heard the Anthropic SDK for Python is generated code, so any patch I write by hand gets wiped the next time it's regenerated. True?**

That belief is mistaken. Most of the Anthropic SDK for Python is indeed generated code, but according to CONTRIBUTING.md in anthropics/anthropic-sdk-python, modifications to the code are persisted between generations. The caveat is that manual patches may result in merge conflicts with changes coming from the generator. Two directories are never touched by it: the generator will never modify the contents of `src/anthropic/lib/` or `examples/`.